Shell commands and package installs in Cowork sessions had no way to reach a port-scoped host, one listed with a `:port` suffix, until 2026-08-17. Claude Desktop v1.32352.0 closed that gap for third-party (3P) deployments by making the suffix apply to both kinds of activity. The setting affected was `coworkEgressAllowedHosts`.